Writing a shared client library for a newsroom's headline, caption and translation tools, a developer reaches the function that builds HTTP headers. Several tools ask Claude for quicker output, and she is unsure which of them need an extra opt-in header to get it.

The header in question is `fast-mode-2026-02-01`, the beta header for fast mode. Beta headers give access to experimental features and new model capabilities before those become part of the standard API. This one is listed as required for exactly one combination: the Messages API with Claude Opus 5, where fast mode is in research preview and access comes through an account manager. The library can therefore add the header when the model is `claude-opus-5`. A Claude Opus 5.5 call on the Claude API needs only the parameter, as in this Python SDK request:

```python
response = anthropic.Anthropic().messages.create(
    model="claude-opus-5-5",
    max_tokens=1024,
    speed="fast",
    messages=[{"role": "user", "content": "Suggest five headlines for a harbor reopening"}],
)
```